The treasurer of a neighborhood housing association has no budget for software. A volunteer has offered to build a meeting assistant for their Zoom calls using models that cost nothing, and the treasurer asks what could go wrong.

The Zoom plugin's guide to AI integration with RTMS, Zoom's feed of meeting audio and transcript data, answers this directly. It sits in the anthropics/knowledge-work-plugins repository and names three limitations of free models, meaning Gemma, Qwen and DeepSeek via OpenRouter.

The first is no image support, so the models can't analyze screen shares. The second is context limits, which may make long transcripts fail. The third is rate limiting, which may produce 429 errors.

Each has a suggested fix in the guide. For images, use a paid model or skip image analysis. For context limits, chunk transcripts and summarize incrementally. For rate limiting, retry with backoff and stagger requests.